**Why a Claude Python script can show no API key in its code**

Sample programs for the Claude API in Python, such as the calendar agent in the tutorial "Build a tool-using agent," contain no key string. The key comes from the process environment, under the name `ANTHROPIC_API_KEY`, and the SDK client reads it from there.

```python
import anthropic

client = anthropic.Anthropic()
response = client.messages.create(
    model="claude-opus-5-6",
    max_tokens=1024,
    messages=[{"role": "user", "content": "Hello"}],
)
```

The constructor for that client is `anthropic.Anthropic()`.